**Q: Does the type of API key matter for removing workspace members? I figured a service account key would be trusted more than a personal one.**

The type makes no difference by default. In a Claude Console organization, `DELETE /v1/organizations/workspaces/{workspace_id}/members/{user_id}` is one of the Admin API's sensitive actions, meaning requests that can change access, weaken protections, or move data. Personal keys, service account keys and Console Admin API keys are all refused with a 403 and the code `api_key_sensitive_actions_disabled`.

Send a short-lived access token with the `org:admin` scope, and unset `ANTHROPIC_API_KEY`, because the SDK and the `ant` CLI send the key when both are set. Keys work only after an admin turns on **Allow API keys to perform sensitive actions**, and from then on anyone who finds a leaked key can perform those actions too.